A paragraph explaining how software libraries work tells Claude nothing it lacks, yet it still costs tokens. An author can catch such passages by asking of each one whether the explanation is truly needed, whether Claude can be presumed to have the information already, and whether the text earns the tokens it uses. These questions follow from the default assumption for writing an Agent Skill: Claude is very smart to begin with, so the Skill should supply only the missing context.